**Associative array, symbol-keyed hash, `json!` value: raw schema forms in three Claude SDKs**

These are the data forms that a raw JSON schema takes in the Claude PHP, Ruby and Rust SDKs, in that order. Structured outputs, the Claude API feature that makes a response follow a schema sent with the request, reads the schema from the output config's `format` in every one of them. A single string property looks like this in each language:

```php
'name' => ['type' => 'string'],
```

```ruby
name: { type: "string" },
```

```rust
"name": { "type": "string" },
```

The Rust line sits inside `serde_json`'s `json!({...})` macro.